**Q:** My verified olympiad proof is a huge pile of cases, and honestly it's painful to read. Does the math-olympiad plugin's rewrite stage try to shorten something like that, or just tidy the formatting?

**A:** It tries to shorten it. The first question in the Presentation Pass Prompt of the math-olympiad plugin (Anthropic's claude-plugins-official repository) is called "hindsight shortcuts." It asks the subagent rewriting the verified proof whether, now that the answer is known, a 3-line argument exists. The discoverer built machinery in order to find the key step, while the rewriting agent already has that step, so it should ask whether the machinery can be discarded. Your situation resembles the prompt's classic example: a long case-bash that, in hindsight, collapses once you spot the invariant.